Players of a Ruby terminal adventure game type a command and then wait for the whole room description to land at once. To hide the delay, the developer collected the full reply and replayed it one character at a time with a timer, which still left the initial silence.

Real incremental output is available from the Claude API through the Anthropic Ruby SDK. The stream returned by `client.messages.stream` has a `text` helper that yields the response text as it arrives, so the fake typing effect can go:

```ruby
stream = client.messages.stream(
  model: :"claude-opus-5-6",
  max_tokens: 64000,
  messages: [{ role: "user", content: "Describe the flooded crypt" }]
)

stream.text.each { |text| print(text) }
```

One condition applies. The loop works only while the stream is still unconsumed. If `stream.accumulated_message` has already read the stream to its end, `stream.text` yields nothing and the player sees no description.